**Available versus usable: production data in Claude app evals**

Production transcripts and logs record what users sent to a Claude-powered application, and so they are the highest-fidelity inputs that an eval can have. Being able to reach them today, in Datadog, a database, S3 or a logging endpoint, does not make them usable in practice. Usability is settled by two questions, both asked before any sample is pulled. The first is whether a retention policy will force the data to be deleted. The second is whether the data holds PII (personally identifiable information) that cannot be placed in a repo.

The reasoning concerns repetition. An eval is typically run when something is about to change, such as a model migration, a prompt rewrite or a new tool. If its inputs must be deleted, it cannot be run again next quarter. A synthetic eval that the team can keep is better than a production-sourced one that it cannot.

A yes to either question leaves three ways to draw on production traffic:

- **Identifiers only.** The repo stores identifiers, and the runner (the script that feeds inputs to the app) fetches the real inputs at eval time. Nothing sensitive ever lands on disk.
- **Owner-anonymized sample.** The data's owner pulls a sample and anonymizes it themselves.
- **Synthetic rewrites.** Each real input is rewritten into a synthetic one with the same shape and difficulty, with the identifying content replaced. The owner sees the rewrites before they are used.

When both answers are no, and the owner is comfortable with it, a sample can be pulled and used as the eval's input source.